Fed. R. Civ. P. 9(b) and most state equivalents require particularity in pleading a claim built on a knowingly false statement. The baseline for that claim asks for a misrepresented material fact or actionable omission, scienter (knowledge of falsity), intent to induce reliance, reliance that was justifiable or reasonable, and damages that the reliance proximately caused. In some jurisdictions an omission is treated differently from an affirmative misrepresentation and is actionable only where a duty to disclose exists. Citing Restatement (Second) of Torts § 525 and CACI 1900, the claim-chart skill in Anthropic's claude-for-legal repository gives this as its fraud / intentional misrepresentation template.